**Isn't Claude model migration just find-and-replace on the model string?**

*We use the SDK's typed constants rather than raw strings, so I figure an automated tool would miss them.*

Typed constants are handled. `/claude-api migrate`, the model migration subcommand of the `claude-api` skill bundled with Claude Code, swaps model IDs across all the languages it supports, and that includes SDK constants:

```text
Model.CLAUDE_OPUS_4_8 → Model.CLAUDE_OPUS_5_5
```

It also does more than a blind replace. Before editing, it sorts each file into one of three classes: a caller, a model definer, or an opaque string reference. The supported languages are Python, TypeScript, C#, Go, Java, PHP, Ruby and cURL.